**Stopping old or borrowed state from being reused**

Grace reviews an MCP (Model Context Protocol) server for a property management firm. The context it sends through clients is tamper-proof, but she asks what happens if another tenant presents a copy, or someone resubmits it next week.

Multi Round-Trip Requests in the MCP 2026-07-28 specification addresses replay of `requestState`, the opaque string a client echoes on retry. Servers SHOULD place three things inside the integrity-protected payload and verify each on receipt:

- the authenticated principal, rejecting state presented by a different principal;
- a short expiry (TTL), rejecting state presented after it lapses;
- an identifier for the originating request, such as the method name and a digest of its salient parameters, rejecting state on a request that does not match.

These checks bound the replay window and prevent cross-user and cross-request reuse. They do not guarantee single use, which needs server-side enforcement.